**`networking` and `injection_location`: two server-side rules**

`networking` and `injection_location` are fields of an environment variable credential, and a self-hosted Claude Managed Agents server adds rules for both. `networking` must have the type `limited`, and each host in its `allowed_hosts` must also appear in the server's `egress.allowed_hostnames` list. `injection_location` is mandatory and must be this JSON value:

```json
{"header": true}
```

The server has further rules beyond these two. Breaking any of them produces a `400` error that names the field at fault.